Among the tools of the Dynatrace MCP Server, a deprecated and no longer maintained plugin in the Claude marketplace, is a group for looking up environment and observability data:

```
get_environment_info
list_problems
list_vulnerabilities
list_exceptions
find_entity_by_name
get_kubernetes_events
```

Two of them begin with `get_`, three begin with `list_`, and one begins with `find_`. Problems and vulnerabilities also appear in the plugin's description of the Dynatrace data it accesses, next to logs and metrics.